**Forwarded text that could pass for the operator's own words**

Lena built a build-repair agent on Claude Code's SDK, running on a cloud platform with telemetry off. While Claude is working, her program injects messages. Some are typed by the engineer on duty, and others are forwarded output from a ticket system. She wants the two kinds kept apart.

These are mid-turn messages, sent while a turn is still in progress. Claude Code 2.1.332 (November 25, 2026) changed mid-turn messages in the SDK and `claude -p` to count as the user's own where feature flags aren't fetched, as on clouds or with telemetry off. The change applies from Opus 4.8 on.

Lena's setup meets those conditions if her model is Opus 4.8 or later. She leaves the engineer's messages as they are and marks relayed text, such as the ticket output, with `isSynthetic: true`.